Matter workspaces, which keep each client or engagement's context separate in the ai-governance-legal plugin of Anthropic's claude-for-legal repository, are off by default. In-house users run at practice level only and never see them. There are two ways to turn them on: they are enabled at the cold-start interview, the plugin's first-run interview, for private-practice users, or they can be enabled by editing the `## Matter workspaces` section in the practice-level CLAUDE.md, the file holding the practice profile.